Searching for a call that sets Claude's company-wide Slack configuration, a developer at a chain of language schools finds operations only for channels and workspaces.

The Claude Tag API (beta, Claude Enterprise organizations only) offers Update Slack Channel and Update Slack Workspace for the two nearer levels. The broadest level, the organization's Slack defaults, can't be changed through the API. An organization owner edits it in claude.ai, mostly on the **Slack** page at claude.ai/admin-settings/claude-tag/channels/slack. The developer scripts the workspaces and channels and hands the owner a list of defaults to enter.

Each level is called a Claude Tag scope. Three is the usual count, but a code channel (one started from another channel) or a channel shared across an Enterprise Grid can have one more level.